Binder Gauntlet's developability reference panel, in the back-tests page of the anthropics/life-sciences repository, has 16 marketed or clinical references. They are anakinra, aprotinin, desirudin, ecallantide, bivalent caplacizumab, one single domain of caplacizumab, ozoralizumab, vobarilizumab, brolucizumab, the KN035 single-domain antibody, the Fv (variable-region) constructs of atezolizumab, durvalumab, avelumab and BMS-936559, Neoleukin-2/15, and the adnectin domain of taldefgrobep alfa. The other 8 of the panel's 24 proteins are research proteins.